A new hire tells Hannah, the IT help desk lead, that signing in to Claude keeps failing even though the account details look right. Hannah wonders whether an automated safeguard stopped the attempt.

She can check with the Compliance API's activity feed, filtered to one type:

```
GET /v1/compliance/activities?activity_types[]=abuse_decision_received
```

An `abuse_decision_received` record means an external anti-abuse service reported a consequential decision about a sign-in or sign-up attempt. Its `decision` field is the decision applied to the session and is either `"blocked"` or `"unspecified"`. The record may also include `abuse_session_id`, the anti-abuse service's opaque session identifier, provided for correlation. That field is optional and can be null.

Hannah compares each record's `actor` and `created_at` with the new hire's report, and she copies `abuse_session_id` into the ticket exactly as given when it is present.